On-demand reports and insights from Claude, available whenever they are needed, are promised by a Claude marketplace listing that ties them to scheduled data updates. The user creates the schedule, and the plugin keeps the data fresh based on it. This description comes from the claude.com listing for Coupler.io, a plugin that connects data sources and apps for analysis with Claude.